**Where do I see why a Claude Approvals classifier gave no answer?**

*One of the classifiers that our policy names didn't return anything on my pull request. Is there a place that shows what happened?*

Yes. Find Claude's comment on the GitHub pull request and open **Classifier results**. It shows the state of each classifier run and the reason for a missing answer, such as a run that reached its budget or a run that had more to read than one run can handle. After that, read the title of the **Claude Approvals** check, which is the check that reports who still has to approve. Titles about a classifier, such as **A classifier's definition cannot be used** or **A classifier reached its run limit**, each have their own next step.